Two features of a hiking-route planner rely on Claude Opus 5.6: a chat panel that makes direct Messages API calls, and a Managed Agents agent that assembles multi-day itineraries. Users say both are slow to finish writing, and the team is deciding which platform to commit to.

Fast mode speeds up output tokens per second by up to 2.5x at premium pricing. With Claude Opus 5.6, the Messages API offers it on both Claude Models on Google Cloud (Anthropic managed) and Claude Models on Google Cloud (Google managed). Managed Agents offers it only on the Anthropic managed platform, which is therefore the one that covers both features. The chat panel sets `speed: "fast"` on each request, and the agent sets it on its model object. The Claude API and Microsoft Foundry do not list fast mode for Claude Opus 5.6.